Lena supports the Macs at a design agency, where each tool starts through a company script that does different setup depending on a named profile. She needs that script to learn which profile applies to Claude Code and still hand over cleanly.

Claude Code's `CLAUDE_CODE_PROCESS_WRAPPER` variable (v2.1.208 or later, ignored on Windows) runs the processes Claude Code starts from its own binary through such a launcher. With the value `/opt/corp/launcher --profile cc`, this script does the job:

```bash
#!/bin/sh
if [ "$1" = "--profile" ]; then
  profile="$2"
  shift 2
fi
# Your organization's setup for "$profile".
exec "$@"
```

The launcher's arguments arrive first, so the script stores `cc` in `profile`, and `shift 2` discards both the flag and its value. What remains in `"$@"` is the Claude Code command. Lena's setup replaces the comment and should reach `exec` within about three seconds.